content-brief-builder, an Agent Skill included in the Content Writer Skills - Automations.app plugin for Claude, takes a content request and turns it into a useful editorial brief. The resulting brief sets out the audience, the objective, the constraints, the source needs, the conversion intent and measurable acceptance criteria for the piece.